`claude_code.api_refusal` is the OpenTelemetry event that Claude Code logs when an API request returns `stop_reason: "refusal"`. Its `event.name` attribute is `"api_refusal"`. A refusal is delivered on a successful response stream and is not an HTTP error. For that reason, `claude_code.api_error`, the event for failed API requests, doesn't fire for refusals, and they are recorded under this event name instead.